Once a credential has appeared in a chat transcript it has to be rotated, and a user who pasted one "so you can just connect it" needs to hear that. The user is also told that nothing was done with the credential and that connectors are authenticated through Claude's connector settings or the environment, not through chat. The plant profile cannot hold it either, since that route covers commercial rates alone. Claude for Manufacturing prescribes this response for its skills in `secret-config.md`, and the plugin never takes credentials from chat.